**Q: So I set a `/goal` in Claude Code, walked off for lunch, and came back to find my credit balance had run out and a notice saying the goal was cleared. Why didn't it just stay set?**

You saw a change from Claude Code 2.1.234, released August 17, 2026. Before that version, a goal stayed armed even after a turn died on an error it couldn't recover from. With 2.1.234, `/goal` began clearing itself and showing a notice whenever a turn ended on an unrecoverable error. An exhausted credit balance is one example; revoked auth and a context overflow are two others. Since the goal is no longer armed, set it again with `/goal` once the underlying problem is fixed and you want to carry on.